**A ceiling for one person, none for another**

Two siblings both pay for Claude Max. Rafael writes fiction as a hobby and refuses to let extra charges creep past a fixed amount each month. Inés consults full time and would rather not be stopped by a cap during client work.

Both preferences are settings for usage credits, the pay-as-you-go option that keeps Pro, Max, and Ultra subscribers working at standard API rates after plan limits. In **Settings > Usage**, Rafael clicks "Adjust limit" and sets a monthly spend limit, the maximum amount he is willing to spend on usage credits each month. His pay-as-you-go usage stops when he reaches it.

Inés selects "Set to unlimited," which removes spending restrictions. She still needs purchased credits, because usage also ends if her balance runs out with auto-reload off.